**Carry-over list for a `self_hosted` switch**

A `self_hosted` environment in Claude Managed Agents (beta) moves tool execution from Anthropic's cloud container to your infrastructure while preserving five things:

- the agent definition
- your application's credentials (an API key, AWS credentials, or Google Cloud credentials)
- your skills
- your MCP servers
- your memory stores

The last item has an exception. Memory stores don't carry over on Claude Platform on AWS or Claude Models on Google Cloud (Anthropic managed).